**What exactly is Netlify Enterprise, and why does it show up on the Claude Marketplace?**

Netlify Enterprise is listed on the Claude Marketplace in the category of deployment platform, and it carries the label "Powered by Claude". The listing describes Netlify as "a unified, secure platform to build and deploy apps." Its pitch divides the work between two products: a team builds its apps with Claude and then brings them to life on Netlify. The words "unified" and "secure" are the listing's own description of the platform, so they are best read as the claim that the listing makes for Netlify Enterprise.